**Decision guide: does the Prefect plugin for Claude fit the task?**

The Prefect plugin, found in the Claude marketplace, connects Claude to Prefect Cloud. Four questions help decide whether it suits a given job.

**Is a run misbehaving?** The plugin fits. Diagnosing failed, late, or stuck Prefect runs is one of its listed uses. Its tool list includes `get_flow_runs`, `get_flow_run_logs` and `get_task_runs`.

**Is the concern the workspace or its workers?** The plugin fits here as well, since reviewing workspace and worker health is another listed use. Among its tools are `get_work_pools` and `list_authorized_workspaces`.

**Is the need to look something up about Prefect itself?** Searching current Prefect documentation and release notes is a third listed use. The tool list has `docs_search_prefect` and `docs_get_release_notes`.

**Does the job require changing something in Prefect Cloud?** In that case the plugin's hosted tools will not do it, because they are read-only. They support inspection, diagnosis, review and search, and any change has to be made some other way. A person who asks Claude to find out why a run is late is asking for something the plugin is listed for; a person who wants the hosted tools to modify a workflow is not.

The seven tools named above are part of a list of 15. The other eight are `get_automations`, `get_dashboard`, `get_deployments`, `get_flows`, `get_identity`, `get_object_schema`, `orientation` and `read_events`. The plugin's marketplace tagline, "Inspect Prefect workflows," describes the scope of the whole set.